# Troubleshooting: spans don't join up with a Claude Code trace

These entries assume that Claude Code's beta tracing is already active. Trace context travels in the W3C format, as a `traceparent` header on requests and as a `TRACEPARENT` environment variable for processes.

**Symptom: a script run by Bash, a hook or the status line finds `TRACEPARENT` empty.**
Look at `ANTHROPIC_BASE_URL`. By default, Claude Code gives local commands, including Bash, PowerShell, hook and status line commands, the variable only when `ANTHROPIC_BASE_URL` is unset or points at the Anthropic API. When the variable does arrive in a Bash or PowerShell command that Claude runs, it holds the context of the `claude_code.tool.execution` span.

**Symptom: an MCP server on `http` or `sse` receives no `traceparent` header.**
The same default applies. With `ANTHROPIC_BASE_URL` set to anything other than the Anthropic API, Claude Code leaves the header off these MCP requests.

**Fix for both when you route through a proxy.**
Provided the proxy tolerates unrecognized headers, set `CLAUDE_CODE_PROPAGATE_TRACEPARENT=1`. Trace context then reaches local commands, `http` and `sse` MCP requests, and model requests.

**Symptom: you exported `TRACEPARENT`, started an interactive session, and its spans have no parent.**
This is intended. Interactive sessions disregard an inbound `TRACEPARENT` so that they don't pick up a stray value from CI or a container. Only Agent SDK sessions and non-interactive `claude -p` sessions read `TRACEPARENT` and `TRACESTATE` from their environment, which they do at the start of each interaction span.